If advisor calls in a Claude API conversation never read a cached prefix, check the tool definition. In the beta advisor tool, where an executor model consults a more intelligent advisor model for planning, the advisor's prompt is cached only on request. Opting in makes every call write an entry with the selected lifetime, and subsequent calls in that conversation read the prompt's stable prefix. The opt-in is the `caching` field:

```json
{"type": "advisor_20260301", "name": "advisor", "model": "claude-opus-5", "caching": {"type": "ephemeral", "ttl": "5m"}}
```